Three browser actions requested in one turn, for example `left_click`, `type` and `screenshot`, mean three answers owed. An application that drives its own browser for Claude through the Claude API runs the click first, then the typing, then the screenshot. Its following `user` message must answer all three, since the API rejects the next request when a call has no answer. The answer to each call of `browser_toolset_20260801` is a separate `tool_result` block that repeats `"toolset_name": "browser"`.